**Backing a diagnosis with specific evidence**

A 5xx error rate of 1.9% against a 30-day mean of 0.2%, a release shipped eight minutes before the reading, and CACHE_SECONDS in StatusPanel.tsx changed from 60 to 0: these are the details a Claude monitoring agent records in the AI-native SDLC playbook's worked incident. The agent also names where its limits come from. CLAUDE.md supplies the 50 requests a second that claims-core, the system behind the claim status endpoint, allows, and the panel's spec.md supplies the permitted staleness of 60 seconds. The evidence goes under Problem and the staleness allowance under Constraints in the agent's intent.md.